`EnvironmentCreateParams`, `BetaCloudConfigParams` and `BetaLimitedNetworkParams` are the Anthropic Java SDK classes used together to create a Claude Managed Agents (beta) cloud environment with limited networking. They describe the create request, the cloud configuration and the network settings respectively. All of them are imported from `com.anthropic.models.beta.environments`.

```java
import com.anthropic.models.beta.environments.BetaCloudConfigParams;
import com.anthropic.models.beta.environments.BetaLimitedNetworkParams;
import com.anthropic.models.beta.environments.EnvironmentCreateParams;
```